A translation pipeline receives its documents in large bursts and forwards them to the Claude API immediately. Some calls are rejected because API demand is high or service capacity has been reached. Retrying with exponential backoff handles the individual failures, and two design changes address the traffic pattern: spread the requests over time, or put a request queue in front of the API. The error these measures target is HTTP 529 Overloaded, type `overloaded_error`.